Every few seconds, a conference-planning app asks the server for the full list of its helper agents and compares it with the previous list, just to learn whether the catering helper has started or stopped.

Claude Managed Agents (beta) already announces those changes. The primary thread, which is the session-level stream at `/v1/sessions/{session_id}/events/stream`, carries lifecycle events for the session threads in which agents work:

- `session.thread_created`: a new thread exists. It includes `session_thread_id` and `agent_name`.
- `session.thread_status_running`: a thread began activity.
- `session.thread_status_idle`: the thread's agent is waiting for input, and `stop_reason` says why it stopped.
- `session.thread_status_terminated`: the thread has ended and takes no more input.

One connection to that stream replaces the comparison loop. The view is condensed: it shows where a subagent's work starts and ends, but not everything in between.